**Q: Looking at the Claude lineup from mid-2024: which model was quickest, and was "just pick the fastest" the advice?**

Claude 3 Haiku had the fastest comparative latency at that time, according to the evaluation in the Claude Cookbook guide "Retrieval augmented generation", published July 2, 2024.

The advice was not simply to take the fastest option, though. It was to choose a model that balances speed and output quality for your specific requirements. Work out how quickly responses must arrive and how good the output needs to be, then select the model that fits both. The latency ranking of Claude 3 Haiku belongs to the models compared in that July 2024 evaluation.